**The `budget_reached` stop reason**

`budget_reached` appears as `stop_reason.type` on a `session.status_idle` event when a Claude Managed Agents (beta) session's tracked list cost reaches its budget. No event that you send resumes a session in this state. Two actions do: changing the budget to a value above the list cost already consumed, or removing the budget. After either one, the work that the budget paused resumes automatically.